Students in a university history course query a study assistant that holds the syllabus and many weeks of lecture notes. To mark where each file begins, the developer types rows of dashes with the file name on the next line, which leaves the name sitting inside the text it describes.

Claude Platform recommends XML tags for labeling files in a long prompt with several documents, for current models such as Claude Haiku 5.5. Each file gets a `<document>` element. Inside it, a `<source>` subtag carries the file name (something like `annual_report_2023.pdf`), a `<document_content>` subtag carries the text, and any other metadata gets a subtag of its own. Content and metadata are then clearly separated.

```xml
<document index="1">
  <source>week3_lecture_notes.txt</source>
  <week>3</week>
  <document_content>
    {{WEEK3_NOTES}}
  </document_content>
</document>
```

Here `<week>` is a descriptive tag that the developer chose for this course.